**Q: Security checklist for the scripts in a custom Claude skill? Credentials are already handled; I'm asking about runtime.**

Two items from the Claude Cookbook's security considerations apply. The first is validation: scripts inside a custom skill should sanitize their inputs. For a skill with Python or JS files in its `scripts/` folder, that means cleaning incoming values before the script acts on them.

The second is an audit trail: log skill usage, which the Cookbook recommends for compliance.

These sit alongside the remaining points on the same list, which are never hardcoding credentials, leaving sensitive data out of skill files, and remembering that skills are workspace-specific for access control.